**Beginner question: where would I record my own ticket number on a Claude Managed Agents session? Should it go in the title?**

Use `metadata` for that. Session creation has two optional fields for labelling. `title` is a string, a human-readable name that appears in logs and dashboards. `metadata` is an object of key-value pairs that you provide, with a maximum of 8 keys.

```ts
const session = await client.beta.sessions.create({
  agent: agent.id,
  environment_id: environmentId,
  title: "Fix checkout bug",
  metadata: { ticket: "SHOP-412" },
});
```

In this TypeScript example, the title is the name people see in logs and dashboards, and the ticket reference is stored as a key-value pair. Both fields can also be updated after creation.